**We maintain a system-wide known hosts file and a `RevokedHostKeys` file on our Windows machines. Does Claude Desktop's SSH honor them?**

That depends on which client connects the SSH remote session. The host key check in Claude Desktop's built-in SSH client reads the user's `known_hosts` file alone. It reads neither the system-wide file nor a `RevokedHostKeys` file.

To get `ssh`'s own host key check, move hosts to the OpenSSH client. On a device with a usable OpenSSH client, set `sshTransport`, the setting that chooses the client, to `system-openssh`. Leaving it unset or `auto` isn't enough for existing hosts, because a host reached only with the built-in client stays there unless the cause was temporary.